An application calls Claude in Microsoft Foundry successfully for about an hour with the same bearer token and then starts receiving `401 Unauthorized`. Expiry is a cause to check, since 1 hour is the typical lifetime of a Microsoft Entra ID access token. Whenever Entra ID is the authentication method, troubleshooting a 401 includes making sure the token is still valid and unexpired.